**Why does `handleItem()` want a secret when `run()` never asked for one?**

*TypeScript SDK, Claude Managed Agents self-hosted worker. I figured the environment key already covered everything, so `workSecret` looks redundant.*

It isn't redundant. Mounting a session's memory stores requires the per-session secret that comes with the work item. A worker that polls with `run()` already has that secret, which is why you never saw it. Once your own code claims items, as a webhook handler does, you have to hand the secret to `handleItem()` in the `workSecret` argument.

The rule is the same in the other two SDKs for this beta feature. Python passes `work_secret` to `handle_item()`, for example `work_secret=work.secret`. Go passes `WorkSecret` to `HandleItem()`, and its polling method is spelled `Run()`.